A property listing agent is benchmarked on Claude Haiku 5.5 and on Claude Haiku 4.5 with thinking on and no history trimming configured. The consulting model's context reuse works on the first and misses on the second.

Both runs use the Claude Messages API's advisor tool (beta, header `advisor-tool-2026-03-01`) with `caching` enabled for the advisor's transcript. The difference is the default that applies when context editing's `clear_thinking` is not configured.

- **Default `keep: {type: "thinking_turns", value: 1}`:** Opus models before Claude Opus 4.5, Sonnet models before Claude Sonnet 4.6, and Haiku models through Claude Haiku 4.5. This shifts the advisor's quoted transcript each turn and causes advisor-side cache misses.
- **All turns kept:** Claude Opus 4.5 and later Opus models, Claude Sonnet 4.6 and later Sonnet models, Claude Haiku 5.5, and Claude Fable and Claude Mythos models.

The misses raise cost without affecting advice quality. Setting `keep: "all"` prevents them.